**How do I keep the platform team on its own model ids in Claude apps gateway? And is the restriction actually enforced?**

Write a policy under `managed.policies` in `gateway.yaml` that matches the team's identity provider (IdP) group and lists the ids it may use:

```yaml
managed:
  policies:
    - match: {groups: [team-platform]}
      cli: {availableModels: [platform-claude-opus-4-8], enforceAvailableModels: true}
    - match: {}
      cli: {availableModels: [claude-opus-4-8, claude-sonnet-4-6], enforceAvailableModels: true}
```

Here `platform-claude-opus-4-8` is an id defined under `models` and mapped to the team's Bedrock application inference profile. The gateway enforces `availableModels` on every request, so the restriction holds.

Keep the closing `match: {}` entry: without it, developers who match no policy get the entire catalog. Pinned developers must also launch Claude Code with `--model platform-claude-opus-4-8`.